Marisol is planning her parents' fortieth anniversary trip, and she trusts what past guests say about a hotel more than the hotel's own brochure. She already uses Claude for planning and wonders whether it can draw on traveler reviews when she picks a place to stay.

The Tripadvisor plugin in the Claude marketplace fits this goal. Its listing carries the line "Find your perfect hotel based on Tripadvisor reviews" and describes the plugin as a server that provides tools to query the Tripadvisor hotels data. Reviews and review ratings are among the things those tools can retrieve. To get it, Marisol goes to claude.com/marketplace/plugins/tripadvisor and selects "Add to Claude", which opens in a new tab.